Linking Claude to a service begins with an authentication flow, which a user starts by finding the service in the catalog and clicking "Connect." That catalog of connectable services sits in the unified directory, which also holds skills and plugins. The place to look for it is the tab labeled Connectors.